Event listeners come first in a Zoom Video SDK Android app: they are registered when the SDK client/context is initialized. The session token is then generated or fetched from the backend. With the token in hand, the app joins the session and establishes its media streams. While the session is active, it handles participant, media and control events. This four-stage sequence is the lifecycle order given by the Video SDK Android 5-Minute Preflight Runbook in the partner-built Zoom plugin, part of Anthropic's `anthropics/knowledge-work-plugins` repository.